A Console Admin API key (`sk-ant-admin01-...`) made while the Claude Compliance API was not enabled does not carry `read:compliance_activities`. A Compliance Access Key (`sk-ant-api01-...`) also lacks it if the scope was left out at creation, and its scopes cannot be edited. The remedy in both cases is a different key: a new one including the scope, or an Admin key that already holds it. Without that scope or the alternative `read:org_audit`, a 403 `permission_error` comes back from the Activity Feed, `GET /v1/compliance/activities`.